**Briefing for a team lead: claude-tag-oncall in the everyday rotation**

Between incidents, the claude-tag-oncall plugin from Anthropic's claude-tag-plugins repository supports a team's rotation in three ways. This briefing covers what @Claude does in each.

**At setup.** A service with no alert rules gets a starter alert set from the skill `oncall-init`, and each threshold carries the mark "(proposed)". As setup closes, the skill offers scheduled routines. It makes a second offer that is opt-in and preceded by a consent question: mining the team's resolved incidents into playbooks that carry hit and miss counts.

**On the alert feed.** The skill `incident-investigate` acts as the standing sorting layer for the alerts that other systems post, and it applies a signal-vs-noise ladder. Repeats, twins and storms are folded into one thread. Flapping and stale alerts are flagged once, and Claude never acks or clears them. Chatter is silenced. The skill also drafts fixes for bad alert rules, and a scheduled review of alerts that nobody replied to is optional.

**At rotation change.** The skill `oncall-handoff` runs on a schedule or on ask. It posts the summary directly as the report, with every number linked to its source. The outgoing oncall can correct the report in place. Claude walks the incoming oncall through the open items and, when that person confirms, notes the acknowledgement at the top. A run that happens unattended leads with a run-summary block and a per-day chart.